# Seeing a seating chart, then picking a slot

An escape-room chain has Claude look at a partner site's booking grid and select a free time. The developer must decide what the "look" action and the "click" action each give back.

These are the `screenshot` and `left_click` members of a driver built on the browser toolset in Anthropic's Python and TypeScript SDKs (beta). In Anthropic's example driver, `screenshot` returns the base64 PNG data for `input.tab_id` inside a `BetaScreenshotResult` with media type `"image/png"`. `left_click` clicks `input.target` in `input.tab_id` and returns nothing, and what Claude reads for it is "Clicked."

```python
def screenshot(
    self, context: BetaToolsetCallContext, input: BetaBrowserScreenshotInput
) -> BetaScreenshotResult:
    data = self.backend.png_base64(input.tab_id)
    return BetaScreenshotResult(data=data, media_type="image/png")

def left_click(
    self, context: BetaToolsetCallContext, input: BetaBrowserLeftClickInput
) -> None:
    self.backend.click(input.target, input.tab_id)
```

`self.backend` is your own browser wrapper. TypeScript spells the media type field `mediaType`.